Someone who wants to take part in discussions about adopting the Model Context Protocol (MCP) in finance can do so by joining a Discord channel. On the MCP Contributors Discord, the channel named `#financial-services-ig` is the way in. It belongs to the MCP Financial Services Interest Group, abbreviated FSIG, which anyone may join.